**Q:** I'm new to Claude Code. I tried `/ultrareview` and got a message with the words `but its shell has moved to` in it. What am I supposed to do?

**A:** Start a new Claude Code session in the repository that you want reviewed, then run the review from that session. The text `but its shell has moved to` can appear when you use either `/ultrareview` or `/code-review ultra`, and the fix is the same for both commands. The wording points to the session's shell having moved to another location. For example, if you want a review of a repository named `billing-service`, begin a fresh session inside that repository and type `/ultrareview` or `/code-review ultra` there.